**Q: Healthcare target. Which operating metrics does datapack-builder cover?**

Six of them. The datapack-builder skill, which belongs to the investment-banking plugin in Anthropic's financial-services GitHub repository and turns CIMs (Confidential Information Memorandums), filings and other material into Excel data packs, has one list for healthcare and services companies. The key metrics to capture are locations or facilities, providers or employees, patients or visits, revenue per visit, payor mix and same-store growth. The skill labels patients and visits as volume metrics. It marks revenue per visit as a currency figure, and it marks payor mix and same-store growth as percentages.